A marketplace owner who wants a Claude Code plugin labeled differently from what its author chose does not need to edit the plugin's `.claude-plugin/plugin.json` manifest. Values written in the marketplace entry, the record that lists the plugin in a marketplace, take priority over the manifest's for the display fields, and `displayName` is one of those fields. This precedence is fixed and applies however the entry's `strict` field is set. The entry does not win everywhere, though: for `version`, the manifest's value is the one that counts.